# Questions about what the Claude directory submissions dashboard shows

**Why isn't my custom connector in the dashboard?**
The submissions dashboard in the developer portal covers remote MCP servers listed in the Claude directory. Custom connectors fall outside it.

**What about my desktop extension?**
Local servers packaged as desktop extensions don't appear either.

**Can I view another company's submission?**
No. Only submissions belonging to your own organization are displayed.

**Does a teammate need an extra permission to see metrics?**
Dashboard access matches submission access: the same plan and role requirements that govern who can submit to the directory. Anyone who meets them can view submissions, metrics and reviewer feedback, and can also edit and submit listings.

**Where do I learn that Anthropic wants changes?**
The dashboard lists your organization's submissions, each with its current status. Requested changes show up as reviewer feedback on the detail page of the submission concerned, and that page is where you address the feedback and resubmit.

**Do the metrics include everyone who uses my server?**
They don't. The metrics, currently in beta, reflect traffic from Claude only, meaning claude.ai, Claude Desktop, Claude Code and other Claude surfaces. A person connecting through a different MCP client is invisible to Anthropic, and so is a local server running on someone's own machine. Your server logs can therefore record activity that the dashboard never reports.